**Can a skill have too many instructions?**

**Q:** I assumed that the more I put into my Agent Skill, the better the agent would do. I documented every scenario I could think of, and now it seems to wander off on tangents. Did I break something?

**A:** The extra coverage is a likely cause. In Agent Skills, an overly comprehensive skill can hurt more than it helps. Once a skill activates, the full body of its `SKILL.md` file loads into the agent's context window, and two things can go wrong when that body is overloaded. The agent struggles to pick out the parts that are relevant, and instructions that don't apply to the current task can send it down unproductive paths. Aim for a moderate level of detail instead of total coverage.